**Worked example: narrowing an agent's tools in the CloudBees Unify MCP Server**

The CloudBees Unify MCP Server, a connector between AI agents and the CloudBees Unify platform, allows tool access to be scoped per request. Scoping means that an agent receives only the tools relevant to its task instead of the whole set. This example sorts tools from the marketplace listing by name for two different requests.

*Request one: look at automation jobs and run one again.* Seven listed tools start with `automation_`. Judging by their names, a fitting subset is:

- `automation_jobs_list`
- `automation_rerun`
- `automation_stop`
- `automation_trigger_by_branch`

The tool `branches_list` sits outside the automation group, but its name makes it a natural companion to `automation_trigger_by_branch`.

*Request two: deal with manual gates.* The remaining three automation tools suit this request:

- `automation_pending_tasks_list`
- `automation_approve_manual_gate`
- `automation_reject_manual_gate`

Because scoping applies per request, the agent in the first request does not need to hold the two gate tools, and the agent in the second does not need `automation_stop`.

*Tools left out of both.* Besides `branches_list`, the listing names six more tools that carry neither the `automation_` nor the `flag_` prefix: `actions_list`, `controllers_list`, `controllers_data_get`, `endpoint_add`, `endpoint_list`, and `extensions_list`. Neither request above mentions actions, controllers, endpoints, or extensions, so all six can stay out of scope until a task calls for them.